The runner is the part of an eval that executes a Claude-powered app against each input example. It is usually a plain Python script, though a CLI, a pytest suite or anything else that suits the stack also works. Under the `claude-api` skill's `/claude-api build-eval` command, Claude does not impose a framework. It reads how the codebase is already structured and fits the eval into that structure.